Listing the available repositories, downloading a package from one of them and checking that package for vulnerabilities can be requested together in one natural-language message to Claude Code. Chaining several steps this way is the multi-step workflow orchestration supported by the JFrog plugin, JFrog's official Claude Code plugin, once it has been installed and authenticated.